**Default versus explicit values in TRES Finance ledger URLs**

The tres-ledger-link skill of the TRES Finance plugin for Claude Code tells Claude to put only explicitly requested filters into a Transactions-tab link, since the dashboard fills in defaults and surplus parameters are noise. It also has Claude ask first when a filter is ambiguous, as with "Q1" lacking a year or "USDC" where several variants exist, because a wrong value silently yields a broken or empty view. The table sets the default or omitted case beside the values that change the view.

| Parameter | Default or omitted case | Other values |
|---|---|---|
| `dateType` | `Last 30 days` (omit) | `Month to date`, `Year to date`, `Last month`, `Before this month`, `Custom date`, `All time`, `Year`, `Quarters` |
| `page` | omit when `1` | another integer |
| `pageSize` | `20` (omit) | another integer |
| `transactionView` | `readyPending` | `onlyReady`, `onlyPending`, `onlyDeleted` |
| `missingCounterMatchedTransfers` | `all` | `false` (has a counter transfer), `true` (no counter transfer) |

An arbitrary range uses `Custom date` with `fromDate` and `toDate`, both UTC dates in `YYYY-MM-DD` form. Under `dateType=All%20time` those two dates are ignored and should not appear.

Two related filters have no listed default: `transactionType` accepts any of `isManual` and `onlyPlug`, and `balanceFactor` accepts `1` for inflow or `-1` for outflow, typically just one of them.

Seven filters are booleans: `showSpam`, `missingFiat`, `failedTransactions`, `nonTaxableType`, `missingCostBasis`, `internalTransactions` and `ignoreFee`. Each defaults to false, so it is written only when `true` and `=false` is never emitted for it:

```
?showSpam=true&missingFiat=true
```